**Lab exercise: comparing effort levels for a coding agent**

**Goal.** Observe how effort, the Messages API value `output_config.effort` that sets token spending, changes a tool-using coding agent on three Claude models.

**Step 1: choose baselines.** Run each model first at its recommended level for agentic coding.

| Model | Baseline |
|---|---|
| Claude Opus 4.7 | `xhigh` |
| Claude Sonnet 5.5 | `medium` for well-specified tasks, `high` for harder or longer ones |
| Claude Sonnet 4.6 | `medium` |

**Step 2: set the output limit.** On Claude Sonnet 5.5, set `max_tokens` to 128,000, the most this model allows, and stream the response. Its thinking uses up part of that limit whether or not the content comes back to you. The field is spelled `maxTokens` in the Java and PHP SDKs and `MaxTokens` in C# and Go. On Claude Opus 4.7 at `xhigh` or `max`, start from 64k tokens and adjust, so that there is room for thinking, subagents and tool calls.

**Step 3: raise effort and rerun.** For each run, record the number of tool calls, whether a plan appears before the first action, how detailed the summary of changes is, and how thorough the code comments are. Higher levels might increase all four on these models, although no single run is guaranteed to show it.

**Step 4: weigh cost against results.** If you include `max` for Claude Opus 4.7, note both numbers. On most workloads it adds significant cost for relatively small gains, and it can overthink some structured-output or less intelligence-sensitive tasks, which is why it is reserved for frontier problems.